Chain-of-thought verification relies on Claude's thinking feature to diagnose an answer that looks wrong. Use thinking with this setting:

```
display: "summarized"
```

Then read the `thinking` blocks, which hold the summarized reasoning. That summary can reveal a faulty piece of logic or an assumption that did not hold. The method belongs to the advanced techniques against hallucination, which is output that is factually incorrect or inconsistent with the given context. It helps locate errors but does not eliminate them, so critical information should still be validated.